**Is `updated_at` enough to detect plugin changes?**

*My sync against the Claude Enterprise Plugins API skips plugins whose timestamp hasn't moved. Safe?*

It isn't fully safe. `updated_at` normally tells you that a plugin has new content or a new served version (the version members get), but it has gaps.

A change to `content_scan` alone leaves it untouched, so a scan verdict that arrives later won't show up in the timestamp. A waiting version, one that is stored but not yet served, moves `updated_at` when it becomes the served version, though not necessarily at the time it is stored. Catch that case by saving `latest_version_id` each run and comparing it on the next. Read `reach` and `content_scan` for every plugin regardless of timestamp.